**How to record a skill in Cowork on Claude for Mac**

Recording lets you create a custom skill by demonstrating a task. Claude receives a video of your screen, clicks, typing, and voice, and it proposes a skill that you review before saving. The feature works in Cowork in Claude for Mac on the Pro, Max, Ultra, and Team plans. Chat, Windows, and the Free and Enterprise plans don't have it. Skills also need code execution to be enabled.

**Prepare**

1. Install the latest version of Claude for Mac.
2. At your first recording, grant the two macOS permissions that Claude requests. Accessibility covers mouse and keyboard tracking, and Screen recording covers screen visibility. macOS may ask you to restart Claude.
3. Close anything that you don't want captured. Keep passwords, secrets, sensitive information, and private conversations out of the session.

**Record**

1. Open Cowork.
2. Click the "+" button in the composer and select "Record a skill." Alternatively, go to your skills, click "Add," and select "Record your screen."
3. Click "Start recording."
4. Keep the microphone on to narrate. The microphone control lets you mute it or pick another input. Spoken explanation tells Claude what the screen can't show, such as your reason for skipping a step.
5. Perform the task as you normally do. The capture bar signals that recording is under way and counts the steps captured.
6. Click "Done" to finish, or click "Discard" to drop the recording so that nothing is created.

Plan for roughly 10 minutes. A countdown shows in the capture bar when about a minute remains. At zero the recording ends, and the material captured up to that point goes to Claude as though you had clicked "Done."